**Q: What should `skipLibCheck` be set to in an ecosystem test project for the Anthropic TypeScript SDK, and why?**

Type-check with `skipLibCheck: false`. With that setting, the published types of `@anthropic-ai/sdk` are checked too, along with the project's own code.

This fits the purpose of the ecosystem tests in the anthropics/anthropic-sdk-typescript repository. They install the SDK from an `npm pack` tarball into small projects to check what users actually get across runtimes, module systems, TypeScript configs, package managers and bundlers. The type declarations published in the package are part of what those users get.